**Some requests from our PHP app to Claude Fable 5.2 end in a refusal and the user gets nothing. Is there a platform feature for that dead end?**

Refusal fallbacks cover this case. On the Claude API, a refused request simply stops unless the code has asked for a fallback, which is a second model named to take over the request. The feature is opt-in, so your app sees the dead end because nothing has enabled it yet. For Claude Fable 5.2 (`claude-fable-5-2`), the fallback model to name is `claude-opus-4-8`. With the PHP SDK, the server-side version goes on the beta call `$client->beta->messages->create()`, with these two arguments added:

```php
fallbacks: [['model' => 'claude-opus-4-8']],
betas: ['server-side-fallback-2026-07-01'],
```